**Q: What are the seven projects Anthropic told defenders to start, and how are we supposed to set them up?**

Anthropic's article "Seven security projects for defenders to start now," written by Michael Moore and published December 18, 2026, lists these:

1. Observability
2. Estate map
3. Resilience
4. Patching
5. Security review
6. Incident response
7. Post-quantum cryptography (PQC)

Moore argues that all seven will take time, and that this is the reason to begin them now. For setup, he asks teams to give every project three things: a named owner, a budget line, and a metric to track. The PQC metric, for example, is the share of systems covered by a cryptographic inventory.